# Code review: managed settings for the Claude Code gateway rollout

A platform engineer proposed this managed settings file, to be pushed by MDM so that Claude Code on every laptop sends its requests through the company's LLM gateway:

```json
{
  "env": {
    "ANTHROPIC_BASE_URL": "https://llm-gateway.example.com"
  },
  "apiKeyHelper": "/usr/local/bin/get-gateway-key",
  "forceLoginMethod": "gateway"
}
```

**On `env`: approved.** The gateway address is where it should be. If we later need a conditional variable such as `CLAUDE_CODE_ENABLE_GATEWAY_MODEL_DISCOVERY`, it goes in this block too. Registry policy or configuration management could deliver the file as well as MDM can.

**On `apiKeyHelper`: approved.** One command for the whole fleet still gives us a distinct key per machine, since it authenticates to our secrets store as whichever developer is local. Our fallback would be sending keys through the usual secrets process and asking developers to set `ANTHROPIC_AUTH_TOKEN` on their own.

**On `forceLoginMethod`: blocking.** The value `"gateway"` looks like it fits this rollout, but the key conflicts with a gateway credential. With any value, `forceLoginMethod` blocks `apiKeyHelper`, `ANTHROPIC_AUTH_TOKEN`, and `ANTHROPIC_API_KEY` when Claude Code starts, and `forceLoginOrgUUID` does the same. As written, developers would be stopped by `Administrator policy requires a Cloud gateway sign-in`. Setting `forceLoginGatewayUrl` brings up that message too, while the other forced-login cases show `This machine's managed settings require a first-party login`. Leave out all three keys.

Revised file:

```json
{
  "env": {
    "ANTHROPIC_BASE_URL": "https://llm-gateway.example.com"
  },
  "apiKeyHelper": "/usr/local/bin/get-gateway-key"
}
```